**Finding what changed before adapting a prior model**

Before an existing part's model is adapted for a new quote, the `rfq-to-quote` skill in Claude for Manufacturing establishes exactly how it differs from the customer's drawing. Once the user has the prior model open in Fusion, Claude is directed to read its name, reference, version, parameters, bodies, sketches and any unsaved changes without writing to it. Every difference is recorded as "parameter: prior value → drawing value, view and zone". These are the opening moves of Path B in the design step, which borrows `design-space-explore/reference/adapt-prior-model.md`, the mechanism `design-space-explore` relies on to produce variants.